Two salespeople at a commercial cleaning company called the same prospect in one week, each working from a different copy of the record. The sales administrator suspects more trouble in HubSpot: blank fields, accounts nobody is assigned to, and deals that may not be tied to the right company.

For a check of this kind, the HubSpot Skills - Automations.app plugin in the Claude marketplace includes hubspot-crm-data-quality. The skill audits HubSpot contacts and companies, deal associations (the links that connect deals to other records), duplicate records, owners, and missing CRM fields. Each of the administrator's worries has a matching item there: the double call points to duplicates, the unassigned accounts to owners, and the blanks to missing fields.

The skill comes with the plugin, which he adds from its marketplace listing using "Add to Claude".